The `commands/*.md` layout is a way of defining Claude Code slash commands as Markdown files in a plugin's `commands/` folder. The example-plugin in anthropics/claude-plugins-official labels it a legacy format and says that new plugins should prefer the `skills/<name>/SKILL.md` directory format. According to the plugin, the two formats are loaded identically and differ only in file layout. It carries the example command in both forms:

```
skills/example-command/SKILL.md
commands/example-command.md
```